A team building a chess-coaching app in Rust reaches Claude through Amazon Bedrock. Their client was copied from an example that uses `anthropic::platforms::bedrock_mantle`, and now they want Claude Opus 5.6 to write the post-game commentary.

Changing the model name is not enough here. The Claude API Rust SDK (`anthropic` crate, in beta) has two Bedrock modules under `anthropic::platforms`: `bedrock_mantle` and `bedrock`. Models that are available only on `bedrock-runtime` need the `bedrock` module, and Claude Opus 5.6 is one of those models. The team therefore builds its client from `anthropic::platforms::bedrock` in place of `bedrock_mantle`.

The module's setup is shown in the crate's `src/platforms/bedrock/mod.rs`, found under `~/.cargo/registry/src/` once the crate is installed. As with any cloud platform client, they start from that platform's `Client::from_env()` or `ClientBuilder::from_env()`, which find the default AWS credentials; `Client::builder()` looks for none.